**Confirmation requests about tool-result instructions**

A confirmation request, in this Claude API tool use symptom, is Claude asking the user to approve instructions that came from a tool result. The likely cause is on the developer's side: the application is delivering its own instructions within the `tool_result` content instead of outside it. Because Claude is trained to view instructions in tool results as potentially untrusted third-party content, it may check with the user. Developers who see this should look at what their code adds to each `tool_result` and move any directions elsewhere.